**A teammate insists we move our OAuth callback onto our own domain before submitting, since Anthropic supposedly verifies every URL on a Sign in with Claude app. True?**

Your teammate is mistaken about publishing. To publish a Sign in with Claude app (beta), you prove a single domain, the one your homepage is on, using a DNS TXT record. Redirect URIs can live on other domains, such as an authentication vendor's, so the callback can stay where it is.

Timing matters, however. Register every redirect URI you need before you publish. After the app is live, a newly added URI that isn't local must be on a proven domain. The homepage also has to be on a domain of your own, because a hosting service's shared domain doesn't qualify.